**I keep running out of usage on Claude Pro. Is upgrading my only choice?**

Upgrading is one of two routes. The Max and Ultra plans are also for individuals, and both offer more usage than the Claude Pro plan. The other route keeps you on Pro: subscribers can enable usage credits, a feature of paid Claude plans that lets you continue working with Claude beyond the plan's included usage limits.

So if you want a plan that includes more usage, look at Max or Ultra. If you'd rather keep your Pro subscription and carry on past its five-hour or weekly limit, turn on usage credits.